Chain 1 of Claude for Manufacturing treats a request like "build it and go straight to the price" or "same as last time," when made before the model or operation list was on screen, as generic continuation rather than a Gate 3 yes. Gate 3 is the estimator's confirmation of the design. The plugin's `approval-gates.md` does let an estimator explicitly override and quote on the unconfirmed model or operation list. In that case the override is recorded with who gave it, and every hour it produced is labelled unconfirmed.